The weekly report for a veterinary clinic's reminder-writing assistant lists an alarming number of failures, although the reminders look complete. The report's query counts every job that reached its final state as broken.

That query misreads `terminated`, the last session status in Claude Managed Agents. A terminated session has ended and is in an irreversible, unusable state, and it can get there by two routes: completion, or an unrecoverable error. The status value is the same in both cases, so `terminated` does not by itself mean failure. To tell the two apart, the developer fetches the session by its ID and has the report classify it from that, not from the status alone. Whichever route it took, a terminated session cannot be used again, so further reminder work needs a new session.